**Harness changes after a history-editing 400**

The harness, meaning the application code that assembles each Claude API request, is where the history-editing 400 gets fixed for good. Stripping `thinking` blocks, or resending with `prefix_mismatch_behavior: "drop_block"` under beta `thinking-binding-controls-2026-08-01`, recovers the request that failed. The step after that is to change the harness so it stops editing history: once `thinking` blocks have been produced, the system prompt, the tool list and earlier messages stay as they were. This holds for models under the check, including Claude Opus 5.6, Claude Sonnet 5.6 and Claude Fable 5.1.